**I was under the impression that mid-loop reasoning falls outside zero data retention. True?**

That impression is mistaken. Interleaved thinking, the Claude Platform feature in which Claude reasons between tool calls, is eligible for zero data retention (ZDR). The eligibility carries one condition: restrictions apply to Covered Models, so find out whether the model you use is one of them before you count on ZDR. The feature is also eligible for HIPAA readiness, and the Covered Models note is attached to the ZDR status only. The endpoint that these data-handling statuses apply to is `/v1/messages`.